**I'm new to Claude Code. Does the way I phrase a request really change how many tokens it uses? I usually type something loose and let it figure things out.**

Phrasing matters. A vague request such as "improve this codebase" triggers broad scanning, and the more context Claude processes, the more tokens you use.

Compare that with "add input validation to the login function in auth.ts". This version names the change, the function and the file, which lets Claude work efficiently while reading only a minimal number of files. When you already know what you want changed and where, put it in the prompt.